Editors can suggest completions and show documentation for Claude API calls because the Anthropic Python SDK types both its requests and its responses. Seeing type errors as well is an optional extra step for VS Code users who want earlier warning of bugs. The step is a single setting: give `python.analysis.typeCheckingMode` the value `basic`.